**Q: My understanding is that the escalation rule in `/math-proof:siege` only kicks in later and switches off once there's a full proof. Correct?**

Yes. The judge's plan brief in the math-proof plugin's siege skill has a placeholder, `{ESC_WAVE}`, that is empty before round ESC_ROUND and holds the Escalation rule from that round on. The rule applies only while no complete written proof or refutation of the [GOAL] claim, the run's headline target, is in hand. Once one exists, including the case where a proved missing statement completes the chain to the goal, the audit rule (which has verify queries check the written proof) and a shrunken wave of queries take over. The rule's items (a)–(c) are then ignored.